Before a bulk change, a robotics manufacturer's IT engineer spot-checks one Slack channel from a Python notebook to see whether Claude's on/off setting is stored on the channel itself.

The Python SDK reaches the Claude Tag API, a beta available to Claude Enterprise organizations only, through `client.beta.organization.claude_tag`. He puts the Enterprise Admin API key in the `ANTHROPIC_API_KEY` environment variable, finds the channel's `slch_` ID by filtering List Slack Channels with Slack's IDs, and retrieves it:

```python
import anthropic

client = anthropic.Anthropic()

channel = client.beta.organization.claude_tag.slack_channels.retrieve(
    "slch_011CZkZmRt4vNq8sHbYw2KdX"
)

print(channel.settings.enabled)
```

The call takes the `slch_` ID from that lookup, and as written it returns stored values. A setting that the channel inherits is `null` in the JSON, so an empty `enabled` doesn't show that Claude is off. Answering that question means reading what applies in the channel.